**Q: I'm wiring up the bash tool in the beta Claude Messages API. What do I put for `type`, and can I call the tool something friendlier like "terminal"?**

Two versioned definitions exist for the bash tool on `POST /v1/messages` (beta): `bash_20241022` and `bash_20250124`. Put one of those strings in `type`. The name can't be customized, because both versions fix it as `"bash"`. That value is what the model uses to call the tool, and it is what you will see in `tool_use` blocks, the content blocks that carry the model's tool calls. Your handler should therefore match on `bash` whichever version you declared.

```json
{"type": "bash_20250124", "name": "bash"}
```

The other version has the same shape:

```json
{"type": "bash_20241022", "name": "bash"}
```